**`archive` and `command` plugin sources**

`archive` and `command` are two of the plugin source types that an entry in a Claude Code `marketplace.json` can use. `archive` has the fields `url` and `sha256` and fetches a zip archive over HTTPS. `command` has the fields `command`, `timeout`, and `mode`. For this type, Claude Code runs the command on the user's machine and uses the directory that the command prints.

```json
"source": { "source": "archive", "url": "<HTTPS URL of the zip archive>", "sha256": "<sha256>" }
```